A neurologist hopes her trial will settle questions about sleep, mood and fatigue as well as its main outcome. She asks whether the planned number of patients is enough for all of them. In the clinical-trial-protocol skill from Anthropic's anthropics/healthcare repository, the protocol's sample size text (Section 9.2) states that the sample size is powered for the primary efficacy endpoint only.

Her extra outcomes are secondary endpoints. For these, the protocol says whether they are expected to have greater, similar or lower effect sizes, and whether the study may have sufficient or insufficient power to detect clinically meaningful differences. It acknowledges that the study is not formally powered for multiple comparisons across all secondary endpoints. If power is limited, the analyses of sleep, mood and fatigue may be considered exploratory and hypothesis-generating.